The Agility CMS MCP server, the connector that gives AI assistants access to Agility instances, has 27 tools according to its Claude marketplace listing. The listing says they cover the full authoring and publishing workflow. They discover instances, locales, containers and sitemaps. They inspect or change content models, component models and page templates. Content items can be retrieved, created, updated, published or deleted across multiple locales. Other tools compose pages from zones and modules, upload, browse and remove media, and move items and pages through approval.